Reviewing a batch of visuals for a new stock report, a senior analyst has ten minutes and wants to know which pictures cannot be missing.

Four charts are mandatory in Anthropic's initiating-coverage skill (equity-research plugin, anthropics/financial-services repository). They are checked when Task 4 (Chart Generation) ends and again in the input verification for Task 5 (Report Assembly):

- `chart_03`: revenue by product, drawn as a stacked area chart
- `chart_04`: revenue by geography, drawn as a stacked bar chart
- `chart_28`: DCF (discounted cash flow) sensitivity, drawn as a heatmap
- `chart_32`: the valuation football field, a horizontal bar chart of valuation ranges

The first two draw on the Task 2 financial model, and the last two on the Task 3 valuation. If the analyst finds one absent, the skill's rule is to stop and complete the missing task before assembly.